**Q: What are the bracketed labels after citations in a PIA from the privacy-legal plugin, and can they be cleaned out?**

They are source tags, and the skill says never to strip or collapse them. The pia-generation skill in Anthropic's claude-for-legal repository tells Claude to tag every citation in a Privacy Impact Assessment (PIA) with where it came from:

- `[Westlaw]`, `[regulator site]` or the MCP tool name, for citations retrieved from a legal research connector
- `[web search — verify]`, for web-search citations
- `[model knowledge — verify]`, for citations recalled from training data
- `[user provided]`, for citations the user supplied

According to the skill, citations tagged `verify` carry higher fabrication risk and should be checked first.